Anthropic's own legal team carried out one of the stringent security reviews passed by Wordsmith, the Claude-powered platform for in-house legal teams. That detail appears in Anthropic's customer case study, which also describes the range of organizations using the platform. At the time of the case study, Wordsmith's customers ran from major UK public limited companies (PLCs) to companies listed on NASDAQ.